"Doesn't it hand off to another model by itself?" asks a teammate reviewing a Go tool that writes escape-room puzzles with Claude Fable 5.2 (`claude-fable-5-2`). One puzzle request was declined on policy grounds, and the job ended there with no puzzle.

No handoff happens unless the code asks for it. Refusal fallbacks let another model take over a policy decline, and they are opt-in: with none configured, a refused request simply stops. The recommendation for `claude-fable-5-2` code is to opt in by default.

The Claude Go SDK offers two routes. The beta `Fallbacks` parameter on `client.Beta.Messages.New`, sent with the `anthropic.AnthropicBetaServerSideFallback2026_07_01` beta, is documented only for the Claude API and Claude Models on Google Cloud (Anthropic managed). On other platforms, the tool registers `betafallback.BetaRefusalFallbackMiddleware` from `lib/betafallback`, passing it to `anthropic.NewClient` before any `bedrock.With...` or `vertex.With...` option.